# What an error response tells you in the Claude Tag API

An error from the Claude Tag API (in beta, for Claude Enterprise organizations, and used to manage Claude Tag in Slack) carries up to three kinds of evidence: the HTTP status, the `error.details.error_code` value, and the rate-limit headers.

Some error statuses report that the work is already done. Adding a credential or a domain entry that a Claude Tag Bundle already holds returns `409`, with `credential_already_exists` for the credential and `domain_already_exists` for the domain entry, and no duplicate is added. Sending a `DELETE` for a second time returns `404` because the resource no longer exists. A credential's ID also starts returning `404` after a person replaces the secret in claude.ai.

The headers show how far a request got. As soon as the API has checked a request against its rate-limit budget, the response includes `anthropic-ratelimit-requests-limit`, `anthropic-ratelimit-requests-remaining`, and `anthropic-ratelimit-requests-reset` for that budget, no matter which status it has. Requests turned away ahead of that check carry none of the three. Examples are a wrong key, scope, or header; an organization without the API, for which every request returns `404`; and an organization that gets an access error because it isn't enabled for changes or has a restricted compliance configuration.

The set of `error_code` values is open, and new ones might appear at any time. A client should read an unfamiliar code as a plain string and handle the response according to its HTTP status. The same tolerance is needed for the `type` field of a guest policy, a reply mode, a setting's source, a Bundle target, a credential's authentication, and a domain entry's action, all of which might gain values.